With a quote due by five, an estimator sees no point in making a copy of last year's part model. She types, "it's quicker, just resave it."

Claude for Manufacturing's `adapt-prior-model.md` tells Claude to decline that request in one line and offer the new-document route instead, which takes one extra call. The file exists to keep one rule: the prior model, meaning the existing model a run starts from, is never overwritten. Saving over it, editing it in place and saving, and having it "updated to the new revision" are all ruled out.

The reason is recovery. The engineer, or the next quote, starts from that model. If it is edited by accident, re-running cannot repair the damage, because the input the next run needs is already gone.